The buffering option of a model gateway is the first thing to switch off when a streaming self-hosted Claude Managed Agents server fails only on long replies. Left on, it can hold a reply past `limits.stream_idle_timeout` (5 minutes by default), which triggers retries that might each be billed and that end in a failed turn. Turning off streaming is the second choice, meant for gateways whose buffering can't be disabled.